Three needs arise when a Claude API request stops using a fixed thinking budget. Claude must be told to manage its own reasoning, so `budget_tokens` goes away and `thinking` becomes `{type: "adaptive"}`; a model whose thinking is on by default, or always on, works with `thinking` left out. Depth still needs steering, which is the job of `output_config.effort`. The output limit must cover reasoning plus the reply, so `max_tokens` needs headroom. Together these changes complete the move to adaptive thinking, available on Claude 4.6 and later models and Claude Mythos Preview.